`idp_connection_id` on the `sso_login_initiated` activity, which records a user starting an SSO (single sign-on) sign-in flow in the Claude Compliance API feed (`GET /v1/compliance/activities`), identifies the identity provider connection the user was sent to. It is `null` or absent when the user was not sent to a single connection, for example when they choose one on the next page. It is absent on activities recorded before the field was introduced.